**Section 8.2 in the clinical-trial-protocol skill**

Step 4 of the clinical-trial-protocol skill, titled "Clinical Protocol Operations and Statistics," is a subskill in Anthropic's healthcare plugin (GitHub repository anthropics/healthcare). Among other things it instructs Claude to write protocol Section 8.2, Safety and Other Assessments, at about 200 lines. Section 8.2 covers laboratory tests, imaging, physical examinations, vital signs, electrocardiogram (ECG) and cardiac assessments, disease-specific assessments, and quality control for all assessments. The ECG and cardiac parts are included only if the study requires them.